**When I replay Claude's turn after a text editor edit, I planned to drop its commentary and keep only the tool call. What does the reference pattern do?**

It keeps everything. In Anthropic's Python example with `claude-opus-5-6`, the `client.messages.create` call that returns an edit result resends the previous messages, Claude's full assistant turn with both its `text` and `tool_use` blocks, and the same `tools` definition:

```python
response = client.messages.create(
    model="claude-opus-5-6",
    max_tokens=1024,
    tools=[{"type": "text_editor_20250728", "name": "str_replace_based_edit_tool"}],
    messages=[
        # Previous messages...
        {"role": "assistant", "content": [text_block, tool_use_block]},
        {"role": "user", "content": [tool_result]},
    ],
)
```

`text_block` and `tool_use_block` stand for the two blocks Claude returned, and `tool_result` is your block whose `tool_use_id` equals the `tool_use` block's `id`.